An IT administrator at a design agency checks what staff have spent on Claude in the last hour and receives an empty list. People have clearly been working, so she wonders whether reporting is broken.

The reply itself can answer that. In the legacy Claude Enterprise endpoint `GET /v1/organizations/analytics/user_cost_report` (Get Per-User Cost, called with a `read:analytics` API key), the top-level field `data_refreshed_at` gives the RFC 3339 timestamp of the export that the response was served from. When no export yet covers any part of the requested range, the field is null and `data` is empty.

Her script should test `data_refreshed_at` before it reports zero spend. A null value means the period has not been exported yet, so she should query again later; the data typically refreshes every 4 hours. New integrations should call `GET /v1/organizations/analytics/cost` instead of this legacy report.